**A sync job that skips ahead too far**

A ride-pooling startup enrolled in Access Transparency copies Claude events into its analytics store. The job's author added a shortcut: after any period with recording switched off, ignore everything dated inside that window, on the assumption that it holds nothing.

That shortcut drops real data. In an enrolled organization, turning off the Compliance API doesn't stop Access Transparency events from being recorded; it only blocks reading them. Once the Compliance API is back on, the Activity Feed (`GET /v1/compliance/activities`, the Compliance API's list of organization activity events) returns them.

The fix is to have the job read back over the off period after re-enabling and keep the Access Transparency events it finds. Ordinary Activity Feed activity from that window won't be there, because it wasn't recorded while the API was off and can't be recovered.